Searching and understanding an extensive codebase more effectively is a benefit that Anthropic's case study attributes to Claude's large context window, meaning the quantity of input the model can handle at one time. The team in question belongs to Stairwell, a cybersecurity company, which relies on Claude internally for two coding tasks: generating code and searching its codebase.